Between screening applicants, emailing prospective customers and chasing investors, a solo founder building a meal-planning app spends most evenings writing messages. She asks whether one system could cover all three.

Anthropic's article "Building AI agents for startups" (November 3, 2025) uses almost exactly this case to illustrate a multi-purpose capability, meaning one foundation that tackles several problems. It describes an AI agent that handles personalized outreach. That single agent can send HR screening questions to candidates, draft customized marketing emails to potential customers, and follow up with investors. Anthropic adds that each use case improves how the agent writes contextually appropriate messages. In the article's picture, then, the founder's three kinds of evening correspondence are uses of one outreach capability rather than three separate projects.